An organization administrator who needs to see where a given federation rule is enabled, workspace by workspace, can ask the Claude API directly. The request is a GET to `/v1/organizations/federation_rules/{federation_rule_id}/workspaces`, with the rule's ID filled into the path. This operation is named List Federation Rule Workspaces. It covers explicit per-workspace enablements only, and it accepts nothing other than an `org:admin`-scoped OAuth access token as its credential.